**Q: I've long forced a tool call to get predictable output from the Claude API. My new model doesn't allow forcing. What replaces it?**

On Claude models that lack forced tool use, meaning they reject the `tool_choice` types `any` and `tool`, set the type to `auto`. Then pick a technique based on what forcing was doing for you:

- **Getting a particular tool called:** Request that tool in a `user` message, and verify in your code that the call happened.
- **Keeping tool inputs valid against your schema:** Turn to strict tool use.
- **Receiving the answer itself as JSON of a fixed shape:** Use structured outputs.

If your tool existed only to carry JSON back to you, the third option fits your goal.